# Code review: a `gateway.yaml` change before moving the Claude apps gateway behind an ALB

A teammate proposed this excerpt of the file that the Claude apps gateway reads at boot. It worked on a laptop, and the next step is a deployment behind an ALB load balancer.

```yaml
listen:
  public_url: http://localhost
oidc:
  scopes: [profile, email, offline_access]
```

**Comment on `public_url`.** This still names the local `http://` origin. Behind the ALB, the identity provider (IdP) will get the wrong `redirect_uri` and login will fail even though it passes locally. Change `listen.public_url` to the external `https://` origin and register `<public_url>/oauth/callback` with the IdP.

**Comment on `scopes`.** The list must include `openid`. Overriding `oidc.scopes` is the right fix when the IdP answers with an unknown or unsupported scope error, and then the value should be exactly what the IdP accepts. The default is `openid profile email offline_access`.

**Test request: Chrome.** Press Approve in Chrome as well as Safari or Firefox. Chrome enforces the Content Security Policy `form-action` directive across the entire redirect chain, so it blocks the button if the IdP forwards to a second host that isn't allowlisted. The DevTools Console on the Approve page names the blocked origin. Each extra origin belongs in `oidc.form_action_origins`.

**Question on groups.** Does every upstream (a provider the gateway forwards model requests to) have a `groups` list? If so, a session with none of those groups gets `API Error: 400 you aren't in a group that can use this gateway`. If the IdP omits groups but its userinfo endpoint returns them, set `oidc.userinfo_fallback: true`. Otherwise add the developer to a listed group in the IdP, which the gateway reads at the developer's next token refresh, or list an upstream with no `groups` last.